# Housekeeping runbook: what you archive, what the server archives, what you delete

Use this runbook for Claude Managed Agents sessions that rely on multiagent orchestration (beta header `managed-agents-2026-04-01`). Such a session holds several kinds of state, and responsibility for each differs.

| Item | How long it lasts | Who acts |
| --- | --- | --- |
| Subagent thread | Available until archived | You |
| Workflow run thread | Archived by the end of its run | The server |
| Session transcript | Persists until deleted | You |

**Subagent threads.** A subagent is an agent that receives a delegated task and works in a session thread of its own.

1. List the session's threads, and stream any whose progress you want to watch.
2. Keep a thread if the delegating agent may still send it follow-up messages.
3. Archive the others. A session allows no more than 25 child threads at once, and idle threads occupy slots like active ones.
4. Leave advisor threads and workflow run threads out of the tally, because the limit excludes them.

**Workflow run threads.** A workflow is a program the agent writes to run many agents in phases and combine their results, and a run is the server executing it in the background. You have no archiving to do here. You can read each thread of the run, but the agent has no way to send these threads follow-up messages.

**Transcripts.** A session is a stateful resource, and its transcript remains stored until you delete it. Multiagent orchestration isn't eligible for ZDR (zero data retention). The single exception covers self-hosted Managed Agents under Legacy ZDR.